**A teammate's Claude Managed Agents stream contains `event_start` and `event_delta` events, and mine never does. We call the same endpoint, so what's different?**

Your teammate has opted in to live previews. Those two event types are the live-preview events, and StreamEvents adds them to the SSE (server-sent events) stream only when the request carries the optional `event_deltas[]` parameter:

```
GET /v1/sessions/{session_id}/events/stream?event_deltas[]=agent.message
```

Pass `agent.message` to preview the agent's messages, or use `event_deltas[]=agent.thinking` to preview its thinking. Leave the parameter off and you still get the event stream, without `event_start` or `event_delta`, which matches what you see now. As with the other Managed Agents session endpoints, the request needs the beta header `anthropic-beta: managed-agents-2026-04-01`.